**Q: My understanding is that Claude can't write a multi-table query from a plain question unless the prompt contains sample queries. True?**

The Claude Cookbook guide "Text to SQL with Claude" (September 23, 2024) shows a case without any samples. Its basic prompt held only instructions, the SQLite schema (an `employees` table with `department_id` and a `departments` table with `id` and `name`, among other columns) and the question. With the model set to `claude-sonnet-5-5`, "What are the names of all employees in the Engineering department?" became a join:

```sql
SELECT e.name
FROM employees e
JOIN departments d ON e.department_id = d.id
WHERE d.name = 'Engineering';
```

The query ran against the test database and returned the matching employee names. The guide adds examples afterward to make the prompt more effective, but this join didn't need them.